**Keeping generated text watermarked when calling Claude with the OpenAI SDK**

An application that counts on Claude's output carrying the text watermark should send neither `temperature` nor `top_p` when it calls the Claude API through an official OpenAI SDK. Depending on which model handles the request, giving either parameter a value that differs from the Claude API default can yield text without the mark. The caution is one of the listed limitations of Anthropic's OpenAI SDK compatibility layer.